**Why cap session length or recycle agent subprocesses?**

Recycling subprocesses from time to time, or limiting how long a session may continue, keeps RAM use in check on a host that runs Claude Agent SDK agents. RAM matters because the number of concurrent sessions on a host is bounded by how many subprocesses fit in it. Both measures answer the same known limitation of the SDK, which is that memory grows over long sessions.